**One service, two callers: a chat window and a nightly summarizer. Same streaming code?**

*Both use the Anthropic Python SDK. I can't tell whether they should consume Claude's response the same way.*

Both callers can open the request with `client.messages.stream(...)`, but they should read it differently. The chat window needs Claude's text while it is being generated, so it loops over `stream.text_stream` and displays each piece. The summarizer only cares about the finished result, so it calls `stream.get_final_message()`. In that case the SDK streams internally, collects the events, and returns one complete `Message` object. The deciding question for any Messages API caller is when the text is needed: as it arrives, or only at the end.